**The `async_` prefix in the Anthropic Python SDK**

`async_<name>` is the naming pattern for the async twin of a function in the Anthropic Python SDK. It applies when a sync function and its async version sit side by side. The SDK's CLAUDE.md contributor guide points to a pair in `_files.py` as the example:

```python
to_httpx_files         # sync function
async_to_httpx_files   # its async twin
```

The prefix is for functions. Methods on `Async*` classes follow a different rule and keep the sync method's name unchanged.